The Document library is a Python library for manipulating OOXML, the XML format inside Word files. The docx skill, a Claude skill reproduced in Anthropic's guide "How to create Skills," tells Claude to use it when editing an existing Word document. According to the skill, the library automatically handles infrastructure setup and provides methods for document manipulation. For complex scenarios, it also allows direct access to the underlying DOM, the document's element tree.